"Turn research into presentations" is a Claude Academy use case in the Education category, built for Claude.ai and estimated at about 15 minutes. It has Claude translate a research paper and its supporting data into slide outlines and speaker notes. Those materials point out which findings are compelling, how the story should be structured and which visuals would help an audience follow it. The result is a framework from which the presenter builds the finished presentation.